**Q: Our account managers want Claude taking notes on client calls. I assumed that enabling the meetings feature in their custom role covers any meeting. Does it?**

Meetings with outside people have their own capability. Claude Enterprise custom roles list two meeting entries. "Claude Meetings (beta)" lets organization members with the role add Claude to their meetings to take notes, create artifacts, and delegate tasks. "Meetings with external guests" lets them add Claude to meetings that include external guests.

Since client calls involve external guests, turn on that second capability in the account managers' role along with Claude Meetings, which is in beta. For a group that should use Claude only in internal meetings, leave "Meetings with external guests" off in all of its custom roles.